For a trade newsletter read by independent planners, an editor is drafting a short item and wants to state accurately what Invesco says its purpose is. She finds the wording in the listing for Invesco for Advisors, a plugin in the Claude marketplace. There Invesco says, "We exist to help you and your clients succeed by solving investing problems." It then gives four forms this can take: making better-informed portfolio decisions, finding clearer ways to navigate changing markets, strengthening client conversations and relationships, and bringing practical thinking to the challenges of building a successful practice. The first two concern investing directly, and the last two concern clients and the business. Because the statement is the company's own account of itself, she attributes it to Invesco in her item.